**Memo to service owners: SDK clients for attributed Claude traffic on Amazon Bedrock**

Our services are written in several languages, and each now has to send a user profile ID so that Claude requests are attributed to the right end customer. This memo covers the choice of client.

User profiles are supported on both Bedrock offerings, Claude in Amazon Bedrock (`bedrock-mantle`) and Claude on Amazon Bedrock (`bedrock-runtime`). The `bedrock-runtime` support spans the Messages API, `InvokeModel` and `Converse`, streaming included.

Please don't point the SDK client for the Claude API at Bedrock. It sends the ID in the `anthropic-user-profile-id` header, which Bedrock doesn't read. The latest client for `bedrock-mantle` puts the ID in the request body, where Bedrock looks for it.

Services on `bedrock-runtime` use a sibling client from the same SDK package for Amazon Bedrock. In its latest version it takes the ID the same way the `bedrock-mantle` client does. The client is called `AnthropicBedrock`, with these language-specific names:

| Language | `bedrock-runtime` client |
|---|---|
| C# | `AnthropicBedrockClient` |
| Go | `bedrock.WithLoadDefaultConfig()` |
| Java | `BedrockBackend` |
| PHP | `Bedrock\Client` |
| Ruby | `Anthropic::BedrockClient` |
| Rust | `bedrock::Client` |

Versions matter for this client. With an earlier release, requests remain unattributed unless the service adds the ID itself. Upgrading solves that, with one step first: look up which models need an earlier SDK version, and compare the list against the models your service calls. A service that has to stay on an earlier version should add the ID manually.